Dana's telemetry collector accepts only protobuf, and it keeps rejecting what Claude Desktop sends through the company's Claude apps gateway.

The gateway server's version may explain it. Before Claude Code v2.1.261 on the gateway server, the bootstrap response that configures Claude Desktop set `http/json` regardless, so protobuf-only collectors rejected the exports. From v2.1.261, Claude Desktop uses `http/protobuf` unless the policy's `env` sets `OTEL_EXPORTER_OTLP_PROTOCOL`, or one of its per-signal variants, to `http/json`.

Dana should upgrade the server and then check the policy for a block like this, which selects JSON:

```yaml
cli:
  env:
    OTEL_EXPORTER_OTLP_PROTOCOL: http/json
```

Claude Desktop exports every signal with a single encoding. One per-signal variant set to `http/json` therefore moves all of its signals to JSON, and she needs to remove those variants as well.